`replacesBuiltinTools.WebSearch` was added to `managedMcpServers` entries for third-party (3P) deployments in Claude Desktop v20.24353.0 (2027-01-05). With it, web search runs through a tool of that MCP server, the one that the administrator names. The tool must take the search text as `query`. An organization that has `WebSearch` in `disabledBuiltinTools` should remove it there only for devices that have this version, because older versions would search at the organization's provider.